**Pull request description: fast mode and a one-hour cache for the trivia host (Claude API, C# SDK)**

*What changes.* The trivia host's call to Claude now uses fast mode, and its long host script is cached for an hour.

```csharp
var response = await client.Messages.Create(new MessageCreateParams {
    Model = "claude-opus-5-5",
    MaxTokens = 4096,
    Speed = Speed.Fast,
    System = new List<TextBlockParam> {
        new() { Text = hostScript, CacheControl = new() { Ttl = Ttl.Ttl1h } },
    },
    Messages = [new UserMessageParam { Content = playerAnswer }],
});
Console.WriteLine($"created {response.Usage.CacheCreationInputTokens}, read {response.Usage.CacheReadInputTokens}");
```

*Fast mode.* One property turns it on: `Speed = Speed.Fast`. The call stays on the non-beta `client.Messages.Create`, so nothing moves to `client.Beta.Messages`. The model for this request is `claude-opus-5-5`.

*Cache lifetime.* The marker's type is `CacheControlEphemeral`. `Ttl` is optional and `Type` is set to `"ephemeral"` automatically, so `new CacheControlEphemeral()` would also be valid. This change names `Ttl.Ttl1h` explicitly; the other value is `Ttl.Ttl5m`.

*Alternatives considered.* A system text block is only one of the places that accept a cache marker. A tool definition has `Tool.CacheControl`, and the request itself has a top-level `MessageCreateParams.CacheControl`. The host defines no tools, and the script is the content we want cached, so the marker went on its block.

*How to test.* Submit two answers in a row and watch the console line. `CacheCreationInputTokens` and `CacheReadInputTokens` on `response.Usage` are the fields that verify cache hits, and reviewers should look for a read count on the second call.